**Q: I just took over as admin for our Claude Enterprise org. What are groups actually for? Are they just labels?**

They do more than label people. On Claude Enterprise plans, a group is a collection of members arranged by team, department, or whatever division suits your organization, and it serves three purposes. First, spending: you can set one per-user spend limit that covers every member of the group, and you can optionally add a single monthly budget that the whole group shares. Second, access: custom roles assigned to groups can determine members' capabilities and permissions. Third, sharing: when a member shares a project, skill, or plugin with a group, everyone in that group can use it, and access updates as people join or leave.